**When approval of customer-managed keys is withdrawn or paused**

Anthropic can withdraw or pause its approval of customer-managed encryption keys for a Google Cloud project that uses Claude on Google Cloud's Agent Platform. A region in that situation does not apply the key control. You can see this through the Claude API beta endpoint `GET /v1/organizations/providers/google/projects/{project_number}/data_controls`: in the `status` map under `cmek`, the region's entry has the type `suspended`.